Kenji writes an MCP client for a translation agency. Short documents come back instantly, while book-length ones take much longer, and he is hunting for a switch that forces background processing on the big jobs.

In the Model Context Protocol Tasks Extension (SEP-2663, created 2026-04-27), that choice belongs to the server. A task is an asynchronous handle that the client polls for its result. Kenji's client only announces that it understands tasks, through its per-request capabilities:

```jsonc
{
  "params": {
    "_meta": {
      "io.modelcontextprotocol/clientCapabilities": {
        "extensions": {
          "io.modelcontextprotocol/tasks": {},
        },
      },
    },
  },
}
```

The server then decides, request by request, whether to create a task or return a normal result. Declaring the capability does not demand a task, so his client has to handle both kinds of response. SEP-2663 is a Final historical record, and the current MCP specification governs.